A progress number in a consolidated tracker may differ from what the task owner posted. In one example, a Slack update claimed "80% done" while the same person's 1-on-1 notes raised complexity, so the tracker showed 45% and the user was told about the change. This is the reconciliation that Claude in Claude.ai performs when it merges updates from several connected tools into a single status view.